A program manager at a logistics firm has three years of tickets in a tracker and a shelf of specs in a document tool. Her engineers have started keeping plans as markdown files in git, and she wants to know whether she must abandon her existing tools.

She does not. In "The path to an AI-native SDLC: where and how to start," published by Anthropic on December 17, 2026, Louis Claxton, Reshmi Krishna and Bernard Park say teams can use their current tools and markdown together. (SDLC stands for software development lifecycle.) For each artifact, such as a spec or a ticket, the team picks one copy as the source of truth and links the two copies. The first link to add is the one from each record to its commit, so her starting job is connecting every ticket to the code change it produced.